**Rerouted midway through a run**

An eval can begin on the requested Claude model and later have a request served by another one through a capacity reroute or a provider fallback. Scores from the substitute say nothing about the model under test. The request records only what was asked for, so the evidence has to come from the reply. Inspect the `model` field of the response on one smoke case, then turn that inspection into an assertion for each call.